Frames from a Zoom call are reaching a hobbyist's C++ program, but he does not know how to get at the pixels or the picture size. The zoom-meeting-sdk-windows skill shows that the Zoom Meeting SDK for Windows delivers raw video in YUV420 format, also called I420, which stores a frame as three separate planes. Each frame is a `YUVRawDataI420` object passed to `onRawDataFrameReceived`. Two methods give the dimensions:

```cpp
int width = data->GetStreamWidth();
int height = data->GetStreamHeight();
```

Three more return the planes. `data->GetYBuffer()` holds Y, the brightness. `data->GetUBuffer()` holds U, the blue-difference. `data->GetVBuffer()` holds V, the red-difference. He needs the width and height to know how much to read, since Y is full resolution and U and V are each a quarter of it.